A human reviewer who disagrees with a recommendation from Anthropic's Prior Authorization Review Skill can change it, subject to conditions. Moving an APPROVE to either DENY or PENDING requires justification. Turning a PENDING into a DENY is allowed with clinical justification, and turning it into an APPROVE is allowed if sufficient documentation has been received. Users make these changes in the skill's Subskill 2. The conditions are set out under "Override Rules" in the Prior Authorization Decision Rubric, `rubric.md`, in the anthropics/healthcare repository on GitHub.